**Batch discounts on the Pricing page**

Among the contents of the Claude Platform Pricing page are the batch discounts, the reduced rates for requests sent through the Batch API. They appear within the full price list at https://platform.claude.com/docs/en/about-claude/pricing. For Claude Opus 5.5, the Batch API discount is 50% on both input and output, applied against base prices of $4 / MTok for input and $20 / MTok for output, where MTok means one million tokens.